"Allow us to use your voice data" is the toggle under Settings > Privacy in Claude for iOS and Android that controls whether voice mode and dictation recordings are shared with Anthropic. Turning it off stops new recordings from being shared. It doesn't delete recordings that were already shared. Removing those takes a separate tap on "Delete shared recordings." The toggle applies to Free, Pro, Max, and Ultra plans.